**The `delivery_health.traces` object**

`delivery_health.traces` is a nested object on a destination in the Claude API's List Telemetry Destinations response (`GET /v1/organizations/telemetry_destinations`). The example response gives it three fields: `last_error`, a string, plus `last_error_at` and `last_success_at`, which carry timestamps. It is distinct from the destination's top-level `traces` object, which holds other fields such as `content_mode`.

```json
{
  "delivery_health": {
    "traces": {
      "last_error": "last_error",
      "last_error_at": "2019-12-27T18:11:19.117Z",
      "last_success_at": "2019-12-27T18:11:19.117Z"
    }
  }
}
```